"Adaptive" and "Adaptive (always on)" are the two thinking labels found across Claude Opus 4.8 and the current Claude lineup. Claude Opus 4.8 and Claude Haiku 5.5 carry the first; Claude Fable 5.2, Claude Opus 5.6 and Claude Sonnet 5.6 carry the second. Adaptive thinking means that the model decides how much to think, with effort steering that decision. It differs from extended thinking, the manual `budget_tokens` mode found on earlier models.